**Q: Our gateway rejects some requests itself under a content policy, and Claude Code then resends them. Can I turn that off?**

Yes, on Claude Code v2.1.334 or later. Have developers set:

```
CLAUDE_CODE_DISABLE_REPLAYED_THINKING_PROBE=1
```

This disables both retries that Claude Code can send after a `400` or `422` whose error body it doesn't recognize, on a request carrying `thinking` or `redacted_thinking` blocks from earlier turns. The first retry repeats the same body, and the second drops those blocks.

There is a cost. The second retry tests whether the LLM gateway rewrote the upstream provider's error for a rejected thinking signature. With the retries disabled, a conversation that the second retry would have recovered keeps failing until the developer starts a new session.